**Glossary: GitHub repository terms in Claude Managed Agents (Java SDK)**

These terms come up when a Managed Agents session works with GitHub code through the Java SDK's beta client, `client.beta()`.

**Session resource.** This is the route by which GitHub code enters a session. The repository is listed in `SessionCreateParams`, and the mount takes place as `client.beta().sessions().create(...)` creates the session.

**Authorization token.** Every repository resource carries a GitHub token of its own, set with `.authorizationToken("ghp_...")` on the repository's builder. It is configured apart from the vault, the credential store that holds the GitHub MCP credential.

**`SessionCreateParams.Resource.ofGitHubRepository(...)`.** This factory method accepts a `BetaManagedAgentsGitHubRepositoryResourceParams` and returns a session resource. It is used when several repositories are gathered into a `java.util.List` with `List.of(...)`. One wrapped entry looks like this:

```java
SessionCreateParams.Resource.ofGitHubRepository(BetaManagedAgentsGitHubRepositoryResourceParams.builder()
    .url("https://github.com/org/frontend")
    .mountPath("/workspace/frontend")
    .authorizationToken("ghp_your_github_token")
    .build())
```

**`client.beta().sessions().resources()`.** Once a session exists, operations on its resources are found here. Calling `list(session.id())` returns the session's resources. Calling `update(resourceId, params)` modifies a single one, for example by replacing a repository's authorization token.

**Resource ID.** A mounted repository is identified by its own ID, and the token update call requires that ID. It is read from the listing:

```java
var listed = client.beta().sessions().resources().list(session.id());
var repoResourceId = listed.data().get(0).asGitHubRepository().id();
```

The index `0` selects the first listed resource, so these two lines give the wanted ID when that repository is first in the list. The `asGitHubRepository()` call reads the entry as a GitHub repository resource before `id()` is taken.